A security engineer at an online retailer wants different gateway and firewall rules for different Model Context Protocol (MCP) tool calls. His rules currently see one endpoint with an opaque JSON payload.

Mirrored headers from SEP-2243 fit this job. That MCP proposal, created 2026-02-04 for the Streamable HTTP transport, copies the method into `Mcp-Method` and the tool name into `Mcp-Name`, so his rules can match on those. It listed these authorization products as supporting header-based processing: Kong, Tyk, AWS API Gateway, Google Cloud Apigee, Azure API Gateway, NGINX, Apache APISIX and Istio/Envoy. Among web application firewalls it named Cloudflare WAF, AWS WAF, Azure WAF, F5 Advanced WAF, FortiWeb, Imperva WAF, Barracuda WAF, ModSecurity, Akamai and Wallarm.

His gateway SHOULD also check that `MCP-Protocol-Version` indicates a version requiring header–body validation, and reject the request otherwise. The proposal is Final; later changes live in the current specification.